Latency matters to a drive-through ordering assistant, so its developer wrote `speed: "fast"` on the request and on each backup. One backup has no fast mode, and the Claude API rejects the call.

Server-side fallback (beta) treats the two placements differently. A value written on a `fallbacks` entry has to be valid for that entry's model: `speed: "fast"` on a model with no fast mode is an invalid value on a supported field and returns a 400 error. When the same value is only inherited from the request, the attempt runs at standard speed. This holds under both `server-side-fallback-2026-07-01` and `server-side-fallback-2026-06-01`.

Deleting `speed` from that entry resolves the error. To see what speed was used, the developer reads `usage.speed`, which is the only resolved setting that the response reports.